**The no-change control: rebuild requirement and noise estimate**

The no-change control, an eval run without the candidate edit that is scored beside it, must repeat any stochastic build sitting between the lever being changed and the score. Re-running the scorer alone is not enough. In hill-climbing a Claude-powered app, the control re-run also estimates the same-environment flip rate at no extra cost, and a keep gate must not be set inside that noise floor.